After every plugin upload, Lena fills in a spreadsheet by hand with its name, owner and versions. She would like her script to record those details on its own.

A successful Create Plugin request in the Plugins API (`POST /v1/organizations/plugins`) already hands them back. It returns HTTP 200 with a Plugin object of `"type": "plugin"`. The object's fields are `id`, `components`, `content_scan`, `created_at`, `created_by`, `description`, `display_name`, `latest_version_id`, `manifest_version`, `marketplace_id`, `name`, `organization_installation_preference`, `organization_installation_preference_inherited`, `owner`, `reach`, `served_version_id`, `served_version_pinned`, `type` and `updated_at`. Lena can map these to columns, allowing for nulls in fields such as `created_by`, `description`, `display_name`, `manifest_version` and `reach`.

The call needs an Admin API key with the `write:plugins` scope in a Claude Enterprise organization. The Plugins API is not available to Claude Platform (Claude Console) organizations or to organizations with HIPAA readiness enabled.